**Install id of a Claude Code plugin**

The install id identifies a plugin for `claude plugin install`. It has three parts in order: the `name` of the plugin's entry in `marketplace.json`, an `@` sign, and the `name` of the marketplace. An entry called `my-first-plugin` in a registered marketplace called `my-marketplace` is installed like this:

```bash
claude plugin install my-first-plugin@my-marketplace
```

Run in a terminal, Claude Code answers with `✔ Installed plugin: my-first-plugin@my-marketplace (scope: user)`.